**Claude-drafted feedback ended on December 7, 2026**

On December 7, 2026, the Claude-drafted feedback feature was removed from Claude Code. One settings key went away on the same date along with the feature, and its name was `feedbackDrafts`. Someone who comes across `feedbackDrafts` in an older Claude Code `settings.json` is looking at a setting that has been removed, tied to a feature that is no longer part of the product.